**Q: Do all versions of Claude's computer tool treat an oversized screenshot the same way?**

They differ. With `computer_toolset_20260801` for computer use or `browser_toolset_20260801` for browser use, a screenshot over the model's image limits is rejected when you return it as a `tool_result`. It is not resized for you. With earlier computer tool versions, the Claude API downscales it like any other image.

The recommended handling is the same in both cases. Resize the screenshot before returning it, then scale the coordinates Claude sends back to your real screen, with `x_screen = x * screen_width / resized_width` and the equivalent for y. Choose the target size from the model's limits: 2576 px and 4784 visual tokens for Claude 4.7 and later models, or 1568 px and 1568 tokens for all others.